**Pinning a marketplace check to one commit**

By default, a repository validation in the Claude Enterprise Plugins API examines whichever branch a synchronization would read, usually the default branch. To check one exact revision, supply its commit SHA in full, all 40 characters; a branch name is accepted in the same place. The repository has to be public on github.com and given as an `https://` URL in the required `repository_url`. The optional field that selects the revision is `ref` on `validate_repository`, shown here in Python:

```python
client = anthropic.Anthropic()

report = client.organization.plugin_marketplaces.validate_repository(
    repository_url="https://github.com/example-org/claude-plugins",
    ref="9fceb02d0ae598e95dc970b74767f19372d61af8",
)
print(f"valid: {str(report.valid).lower()}")
```